Logout in the Claude Office add-in (More options, then Logout) clears credentials as well as ending the session. It removes the stored token or key, such as an LLM gateway token or a Microsoft Foundry API key, and it removes connector sign-ins. The effect may extend beyond the pane where the user selected it, because logging out can sign out other Claude panes on the same device. It also deletes saved Claude for Outlook conversations and writing style.